Claude Duet, a proactive agent that runs on your Claude account, has limited availability during its research preview. Whether you can use it depends on two things: your plan and your country. The help center lists who can get access. If your account doesn't have access yet, you can join the waitlist.